**Missing versus unconsented `user_impersonation`**

Two problems with the `user_impersonation` permission can stop Entra ID sign-in in Claude Desktop on 3P with Microsoft Foundry. When the permission was never added under **API permissions** on the app registration, the error is `AADSTS650057`, and adding it is the fix. When no administrator has chosen **Grant admin consent** and the user hasn't accepted the consent prompt (possible only where the tenant allows user consent), either form of consent resolves it, and the error is `AADSTS65001`.